**Switching tiers without mixing documents**

Moving from one tier of filings to another takes a cleanup step first. Suppose the `core` filings are already downloaded and this command comes next:

```bash
python3 fetch_data_room.py --tier=quickstart
```

The script halts on finding files that belong to a different tier. Leftover files also matter to the build, which takes in everything the folder holds. For both reasons, the knowledge-wiki quickstart in anthropics/claude-quickstarts tells users to empty `data_room/docs` before they fetch another tier.